`CLAUDE_CODE_PLUGIN_PREFER_HTTPS=1` makes Claude Code use HTTPS for the tag lookup that finds an earlier compatible plugin release, one that supports the user's Claude Code version when the newest release's `engines` range doesn't. It matters for users who have no GitHub SSH key, in two cases: the plugin's source is written as `owner/repo`, or it is a relative path in a marketplace added with that shorthand. Plugin authors should tell such users to set it. The earlier-release fallback needs Claude Code v2.1.323 or later.